Finishing one component before starting the next is a habit that a developer can ask of Claude on a job lasting many sessions. The prompt should say so outright, telling Claude to complete components efficiently before moving on. It should also ask, just as explicitly, that Claude record how far it has come and concentrate on incremental work. In Anthropic's prompting guidance for agentic systems, these requests fall under two practices: emphasizing incremental progress and encouraging complete usage of context.